**Querying Confluence relative to the current user and date**

Content that the current user contributed to and that changed in the last 30 days can be found in Confluence without hard-coding a name or date:

```
contributor = currentUser() AND lastmodified >= now("-30d")
```

Both `currentUser()` and `now()` are Confluence Query Language (CQL) functions, and `now("-7d")` is another relative form. Period boundaries come from `startOfDay()`, `startOfWeek()`, `startOfMonth()`, `startOfYear()` and `endOfDay()`. The confluence plugin's API reference in Anthropic's claude-tag-plugins repository also includes `currentContent()`, `currentSpace()`, `favouriteSpaces()`, `recentlyViewedContent(limit, offset)` and `recentlyViewedSpaces(limit)`.